Maryland Community Compass, the State of Maryland's free neighborhood development platform, covers four areas. Find Funding aggregates federal, state, and philanthropic programs. Site Feasibility evaluates individual parcels across federal, state, and local datasets. Community Plans holds published comprehensive, small-area, and neighborhood plans that can be searched inside. Neighborhood Insights supplies census-tract-level metrics, with state and county medians for comparison.